**Decision guide: does a task fit Unstructured Transform?**

The Claude marketplace listing for the Unstructured Transform plugin names five common uses. A task that matches one of the questions below is of a kind the listing describes.

- **Does a coding task depend on a written spec?** Specification PDFs can be fed into the task.
- **Must answers rest on particular documents?** The listing names grounding answers in policy or contract documents.
- **Should enterprise files become searchable?** Building a Q&A corpus over them is a listed use.
- **Are specific fields needed?** Structured fields can be pulled from forms, invoices or contracts against a JSON schema.
- **Is a RAG (retrieval-augmented generation) pipeline being built?** Large document sets can be prepared for it.

Three further questions shape how the work is done.

**Is there already a schema?** A schema describes the fields to extract. If the user has one, Unstructured Transform extracts structured JSON from the document against it. If not, the plugin can draft the schema.

**Is enrichment wanted?** The vision-language passes are optional. They cover descriptions of images and tables, conversion of tables to HTML, named-entity recognition and generative OCR (optical character recognition).

**Are the documents large?** Work runs as an asynchronous job, and the results arrive outside the conversation by way of a short-lived download link. According to the listing, this out-of-band delivery keeps even large documents from overwhelming the conversation.